**I have a logo image to ship with a skill. I guess I need to paste it into the Terraform config as text somehow?**

There's no need. Each `file` block of an `anthropic_skill` resource in the Anthropic Terraform provider sets `path` plus exactly one of two arguments. `source` is the path of a file on disk, and binary files work with it. `content` is text written in the configuration. Use `source` for the image, and never set both arguments in one block:

```hcl
file {
  path   = "brand-kit/logo.png"
  source = "assets/logo.png"
}

file {
  path    = "brand-kit/colors.md"
  content = "Use the navy palette for headings."
}
```

The skill also needs its `brand-kit/SKILL.md` file block.